A startup CTO is watching the token bill of a language migration and asks whether the second look at every compile fix could be dropped. The survey build prompt in Anthropic's Claude Code Migration Kit (`05-survey-build.md`) requires that second look. It calls for adversarial review on every fix, under the same contract as Step 3: fixer and reviewer work in separate contexts, and every finding cites a rule or a source line.

The prompt admits the price: the review doubles each module slice's cost. It also gives the reason for paying. An earlier migration run, called Run 1, skipped the per-file review pass entirely, and the exact failure class that the review catches survived to the compiler. The prompt points to RUN-NOTES, under Run 1 deviations, for that record. Following the prompt, he keeps the review in the budget.